**Worked example: correcting a mis-routed delivery at Docketly**

Docketly is the 50-person sister company of ABC Legal, a U.S.-based legal document delivery company. It is where ABC Legal CTO Brandon Fuller's "deliveries-as-code" system started. The system uses agents to tune how work gets routed, as described in Anthropic's August 17, 2026 customer story on Claude Managed Agents.

Docketly organizes its work around deliveries, and each delivery has its own ruleset for routing and handling. All 145 or so rulesets are single YAML files in git rather than records in an admin screen.

Suppose one delivery is being routed wrongly. The correction moves through four agents and one person:

1. An agent posts its weekly verdict to Slack, where someone flags the mis-routed delivery with an emoji reaction.
2. The Harvester agent turns that reaction into a label.
3. The Tuner agent opens a pull request on the YAML.
4. A human reviews and approves the pull request. This review is the only manual step in the loop.
5. A fourth agent pushes the merged config to the production database, executing only what the human already approved.

In practice the emoji can become a merged change to that delivery's routing rules within the week.

Two of Fuller's working principles are visible here. The first is to think of everything as code: "Code is just structured text. LLMs are text engines," he said, and he applies this to prompts, schemas, dispatch rules, notification templates and business configurations as well as traditional software. The second is to use the pull request as the control surface: "If you want an agent involved in a decision, make the decision look like a pull request." Version control supplies line-by-line comments, approval workflows and immutable audit trails.